**Q: My prompts in Claude Code are one-liners, so I figured each message costs almost nothing. Why does a long session get so expensive?**

Your prompt is only one of three things sent. On every turn, Claude Code sends the model the conversation so far (every previous message in the session), the project context (your `CLAUDE.md` and any files Claude has read), and your new prompt. The conversation so far grows the fastest. A long debugging session in which Claude has read twenty files and produced fifteen diffs carries all of that on each later message, however short your prompt is. Both cost and context limits originate in that accumulation.